"Dignity-driven AI" is a phrase coined by the National Domestic Workers Alliance (NDWA) for its approach to the technology. Chief Strategy and Impact Officer Alistair Stephenson said it starts with a different question: not "What can this technology automate?" but "Whose life and work can this improve, and who gets to decide?" He defined it as using technology to strengthen workers, support human connection, expand worker voice, and improve the quality of work.